Imagine comparing two observability tools for viewing Claude Managed Agents sessions, tool uses and Messages API requests. One vendor is an Anthropic partner and the other has no such listing. Partner status does not settle which of them can receive OpenTelemetry traces, the request records that the Claude API and the Anthropic SDK generate. The unlisted tool qualifies too if it accepts the OpenTelemetry Protocol, abbreviated OTLP, so protocol support is the thing to confirm with that vendor.